**An unexpected tool result appears in a Managed Agents thread**

If a client sees a result for a custom tool call that it never submitted, the Claude Managed Agents (beta) server has ended that call early. An interrupt is one situation that causes this. The result shows up on the thread where the call originated and refers to the id of the `agent.custom_tool_use` event, the event emitted when the agent called the tool. From that point the client leaves the tool unstarted, halts it if execution already began, and sends no further events for the id.